**Worked example: scoping a staffing tool for Zoom Contact Center**

Suppose a developer plans a tool that adds many agents to Zoom Contact Center, gives them skills and places them on teams. The granular OAuth scopes below, which are the scope strings tied to individual endpoints, come from `granular-scopes.md` in the Zoom plugin of Anthropic's knowledge-work-plugins repository.

The tool first creates profiles in bulk, which is mapped to `contact_center:write:batch_users:admin`. That scope also covers batch updating user status, so status changes in bulk add nothing to the list. Next it assigns skills with `contact_center:write:user_skill:admin` and confirms them with `contact_center:read:list_user_skills:admin`. To show each user's queues it needs `contact_center:read:list_user_queues:admin`.

For team placement, the tool lists teams, their parent and child teams, and their current agents and supervisors. One scope, `contact_center:read:team:admin`, covers those reads as well as getting a single team. Creating a missing team and assigning agents or supervisors come under `contact_center:write:team:admin`.

```
contact_center:write:batch_users:admin
contact_center:write:user_skill:admin
contact_center:read:list_user_skills:admin
contact_center:read:list_user_queues:admin
contact_center:read:team:admin
contact_center:write:team:admin
```

A second version that corrects and undoes work needs more. Batch updating profiles is mapped to `contact_center:update:batch_users:admin`, and batch deleting them to `contact_center:delete:batch_users:admin`. Removing a user's skill takes `contact_center:delete:user_skill:admin`. Moving or updating a team takes `contact_center:update:team:admin`. Unassigning agents or supervisors takes `contact_center:delete:team:admin`, which is the same scope that deletes a team.